Environment networking limits in Claude Managed Agents (beta), meaning `limited` networking and its `allowed_hosts` list, govern cloud environments. A self-hosted sandbox needs equivalent limits on its traffic, and you configure them in your own firewall. The firewall has a gap to account for: MCP servers that an agent declares are not limited by it. Review those declared servers yourself, along with any MCP servers your application sets for a particular session.